Moderators of a woodworking community hand-write a summary for every member post that contains a video, because the site's search only understands words. Posts typically alternate between explanation, progress photos, and short clips of a joint being cut.

A multimodal embedding model removes that chore by turning mixed media into vectors that can be compared by meaning. Anthropic has no embedding model for Claude Platform developers, but Voyage AI by MongoDB offers `voyage-multimodal-3.5`, which vectorizes interleaved text, images, and videos. It is called with `multimodal_embed()` instead of `embed()`, has a 32,000-token context length, and defaults to 1024 dimensions.

The version number matters here. The predecessor, `voyage-multimodal-3`, handles interleaved text and content-rich images such as screenshots of PDFs, slides, tables, and figures. Video support comes with `voyage-multimodal-3.5`, so posts with clips go to that model.